Long conversations with Claude pile up material that no longer matters. Each extra piece costs money, pushes the request toward context limits, and weakens the model's focus, since added context yields diminishing returns. A developer who wants to curate the history actively, dropping specific content while the conversation continues, can use context editing, which the Claude API offers in beta for selective clearing at runtime.